# How to undo the last edit to a Managed Agents memory in Python

An agent has just overwritten a useful note, and the earlier wording needs to come back. Memory stores in Claude Managed Agents (beta) make this possible because each change to a memory writes an immutable memory version with a `memver_...` ID.

No restore call exists. The store resource offers `create`, `retrieve`, `update`, `list`, `archive` and `delete`, and the `memory_versions` calls are `list`, `retrieve` and `redact`. A rollback therefore reads the old version and writes it back. In the Python SDK code below, `client` is the SDK client, `store` is the memory store and `mem` is the memory.

**1. List that memory's history.** Results arrive newest first. Without `memory_id`, the list covers the whole store.

```python
versions = client.beta.memory_stores.memory_versions.list(
    store.id,
    memory_id=mem.id,
)
for version in versions:
    print(f"{version.id}: {version.operation}")

version_id = versions.data[1].id
```

Index 1 is the second most recent version in the result, which here is the state before the last edit.

**2. Fetch the full text.** An individual retrieve adds the complete `content` body to the fields that the list returns.

```python
version = client.beta.memory_stores.memory_versions.retrieve(
    version_id,
    memory_store_id=store.id,
)
print(version.content)
```

**3. Write it back.**

```python
client.beta.memory_stores.memories.update(
    mem.id,
    memory_store_id=store.id,
    content=version.content,
)
```

If the memory itself was deleted, use `client.beta.memory_stores.memories.create()` instead, provided the version is still retained. Each version is kept for 30 days after it is written, and the recent versions of a live memory are kept whatever their age. Export versions through the API when a longer history is needed.